When asking the primary owner for a key, state what the integration will do with Claude's Slack settings. An audit job that only looks needs `read:claude_tag`. A provisioning job that edits channels needs that scope plus `write:claude_tag`. Either way, the result is an Enterprise Admin API key for the Claude Tag API (beta, Claude Enterprise only). No request is exempt from sending the beta value `experimental-claude-tag-2026-10-21`; callers on the SDK or the `ant` CLI get it automatically, while other clients have to set the beta header themselves.